With a leadership meeting approaching, an internal communications manager needs a web page for it that looks like it belongs to the company, along with a short way for invitees to reply.

Building a branded event page is one of the uses named for the RSVPify connector, which lets Claude work in the RSVPify event operations platform. Its listing in the Claude marketplace gives this example prompt: "Create a new event website for our Q1 leadership summit on March 12 in Chicago, brand-fetched from acme.com, with a two-question RSVP form."

That single request carries the event's name, date and city, the web domain from which the branding should be fetched, and the length of the reply form. The manager can follow the same pattern, substituting her own meeting details and her company's domain for acme.com.